**Five intentional gaps in the sample Python async tool loop**

Anthropic's sample Python loop for async tools on the Claude Messages API answers a slow tool call with a `status: "running"` result and delivers the outcome later. It is kept short on purpose, so five things are absent:

- progress updates from a call that is still running
- user messages beyond the opening one
- recovery after the SDK's retries are used up
- cases for server tools, the MCP connector and programmatic tool calling
- the `thinking` parameter and `fallbacks`

An application that needs any of these adds it in its own code.